# How to renew an AWS SSO sign-in automatically in Claude Code on Amazon Bedrock

An expired SSO session does not have to be renewed by hand. The `awsAuthRefresh` setting gives Claude Code a command to run when the AWS credentials it uses for Amazon Bedrock expire.

**1. Add the setting.** Put the following in your Claude Code settings file, replacing `myprofile` with your SSO profile's name:

```json
{
  "awsAuthRefresh": "aws sso login --profile myprofile",
  "env": {
    "AWS_PROFILE": "myprofile"
  }
}
```

Placing `AWS_PROFILE` in the `env` block has a side benefit: a settings file can hold environment variables that you don't want to leak to other processes.

**2. Know what triggers it.** The login command stays idle while the credentials work. Claude Code turns to it only on finding the credentials expired, whether by reading their timestamp locally or by receiving a credential error from the API.

**3. Expect a confirmation call first.** Claude Code calls STS `GetCallerIdentity` before launching the command. If that call shows the credentials still work, the command is skipped. On a network with a proxy, the call follows your proxy configuration and honors `HTTPS_PROXY` and `NO_PROXY`.

**4. Finish the sign-in.** In an interactive session, whatever the command prints appears on screen, so you can read a URL or code and complete the browser-based sign-in. You cannot type anything to the command itself, so choose one that needs no keyboard input. The setting is meant for commands that modify the `.aws` directory.

**5. Continue working.** Claude Code retries the request using the refreshed credentials.